Faster agreement on contracts is the benefit Juro puts forward for linking its contract tooling to Claude. Alongside speed, Juro claims that the link brings frontier AI into a team's contract repository and allows business colleagues to keep working in whichever AI platform they choose. The link in question is Juro's MCP server, presented in the Claude marketplace as Juro contracts.